Carta Healthcare is a medium-sized North American healthcare company whose Lighthouse platform uses Claude for clinical data abstraction, the work of extracting answers to clinical registry questions from hospital records. In its Claude customer case study, Carta Healthcare described a plan to expand its AI capabilities so that they could handle more complex registry scenarios. The example given was cases with multiple procedures. The company stated this as a plan for the future, separate from the results that Lighthouse had already delivered.